A game developer is making a trivia app for remote team socials on Zoom. One copy of the app sends a note to another copy, but the other side never hears anything.

In the Zoom Apps SDK, that note travels through `postMessage`. According to the troubleshooting guide in the Zoom plugin, part of Anthropic's knowledge-work-plugins repository, a `postMessage` that is not received means the app instances are not connected.

The guide's fix has two steps in a set order. The app calls `connect()` first, and then it waits for `onConnect`. Only after that does she send with `postMessage`. If her code sends as soon as it loads, she should look for a missing `connect()` call or a send that runs before `onConnect` arrives.